# Worked example: one scheduled Cowork task on a third-party gateway

An organization runs a third-party (3P) deployment of Claude Desktop through its gateway and has updated to v5.1231.0 (2026-11-10). Its `inferenceModels` setting, which names the models allowed, has one entry: `claude-opus-5`. A scheduled Cowork task was saved earlier on `claude-opus-5-5` and uses Auto mode.

**Step 1: is the saved model allowed?** It is not. The release changed each ID in `inferenceModels` to allow only the version it names, so `claude-opus-5` stopped allowing `claude-opus-5-5`.

**Step 2: which model does the task use?** Sessions and scheduled tasks saved on an unlisted model were changed to run on the default model, the first one in the list. The task runs on `claude-opus-5`. Adding `claude-opus-5-5` to the list would allow the saved model again. A deployment on the Claude API faced a further rule, since a list of only retired Opus 4 or 4.1 models no longer started sessions and a current model had to be listed.

**Step 3: the gateway returns 529 at 02:00, before Claude responds.** Under this version, a run failing on a provider or gateway server error such as 500 or 529 at that stage was retried. Retries end six hours after the first failure, here at 08:00. One refused token renewal along the way would not end the sign-in through the gateway or identity provider.

**Step 4: a retry gets through and needs three shell commands.** Cowork tasks in Auto mode were changed to wait for Auto mode's check before each one, usually one extra provider request per command. Any command that the check blocks or cannot check does not run.